A newsroom editor reports that the budget text above her Claude message box vanished in the morning, then came back when she clicked into the app again. The systems administrator wonders whether to open a ticket. He searches `main.log` in the logs directory on her device for `sessionStatusLine` and sees `was stopped after 10 seconds`.

The text is the status line in Claude Desktop on third-party (3P), produced by a program the organization installs. That entry means the program hit the time limit. A run that takes longer than 10 seconds makes the line disappear, with no error shown to the user. Claude Desktop runs the program again at moments such as the end of a turn or the app regaining focus. If the line appears after a later turn ends or the app regains focus, as it did for the editor, nothing needs fixing.